**What `"omitted"`, `max_tokens` and a task budget each achieve**

`thinking.display` set to `"omitted"` keeps thinking text out of Claude API responses, without changing what Claude generates or what is billed. `max_tokens` is the setting for a hard limit on output. A task budget works at a larger scale: it gives a target for a whole agent loop. The first two appear together here:

```json
{
  "max_tokens": 16000,
  "thinking": {"type": "adaptive", "display": "omitted"}
}
```